Appointment reminders kept going out from a dental clinic's scheduling assistant after the receptionist typed "stop sending those." Claude had confirmed that the batch was over, yet patients' phones were still buzzing.

The developer had modeled the batch as an async tool call on the Claude API, meaning a call that reports `running` first and delivers its outcome later. The stop handler wrote a `tool_result` marked `failed` and did nothing else. That result is purely a notice to Claude that the call has ended. It has no effect on the job behind the call.

Ending a call early therefore takes two actions. The application writes the `failed` result so that Claude stops expecting an outcome, and its own code halts the sending queue, or whatever build, job or process the tool started.